A counselor who refers clients to the National Sexual Assault Hotline hears that its operator uses AI and wants to know whether a frightened person will first be sorted by a chatbot. According to William Bondurant, CTO of RAINN, the organization that runs the hotline, the answer is no. He told Anthropic that AI is not going in front of the survivor and that RAINN is not putting up a bot to triage people. The mission, he said, is to put a survivor in contact with a trained human. RAINN does use Claude, for example through Claude Code to build messaging integrations, but Bondurant drew the boundary plainly: "Everything Claude does at RAINN is on the way to that connection, not in place of it."